On his company laptop, a solutions consultant is setting up a fork of the long-horizon coding agent demo (`anthropics/riv2025-long-horizon-coding-agent-demo`, an archived AWS re:Invent 2025 project). He needs the workflow files in his new GitHub repository, but every `git push` is rejected.

The project's deployment notes, `LEARNINGS.md`, describe this case. Some corporate environments run git hooks, such as a code-scanner hook, that prevent `git push` to repos not on an allowlist. The documented workaround is to upload workflow files directly through the GitHub Contents API with the `gh` command:

```bash
gh api repos/<GH_OWNER>/<GH_REPO>/contents/<PATH> \
  -X PUT \
  -f message="chore: add file" \
  -f content="$(base64 -i <LOCAL_FILE>)"
```

Here `<GH_OWNER>/<GH_REPO>` is the target repository, such as `myorg/myapp`, `<PATH>` is the file's location in it, and `<LOCAL_FILE>` is the local file, which is sent base64-encoded.